Customer-managed encryption keys (CMEK) and Claude Security can't be used together. When an organization turns on CMEK, Claude Security is turned off for that organization. Claude Security is the capability built into Claude that continuously watches codebases for security vulnerabilities and suggests targeted patches, and it is available in beta to users on Enterprise plans.